# How to create a Managed Agents agent and environment in Python, and find them in your traces

A Claude Managed Agents session needs an agent (model, system prompt and tools) and an environment (the container where tools execute). In the code below, `client` is a Claude Python SDK client with OpenTelemetry tracing on, `MODEL` is a model ID such as `claude-sonnet-5-5`, and `BETAS` is the value your project passes as `betas` on these beta calls.

**1. Define the agent.** The entry `{"type": "agent_toolset_20260401"}` adds the prebuilt toolset: bash, file read/write/edit, and search tools. A custom tool goes in the same list.

```python
agent = client.beta.agents.create(
    name="release-notes-helper",
    description="Looks up a package version and reports on it.",
    model=MODEL,
    system="You are concise. Use tools when they help. Reply in two sentences or fewer.",
    tools=[
        {"type": "agent_toolset_20260401"},
        {
            "type": "custom",
            "name": "get_latest_version",
            "description": "Return the latest released version of a package on the internal registry.",
            "input_schema": {
                "type": "object",
                "properties": {"package": {"type": "string"}},
                "required": ["package"],
            },
        },
    ],
    betas=BETAS,
)
```

The result exposes `agent.id` and `agent.version`.

**2. Create the environment.** This agent needs no outbound network, so it uses limited networking.

```python
environment = client.beta.environments.create(
    name="otel-cookbook",
    config={"type": "anthropic_cloud", "networking": {"type": "limited"}},
    betas=BETAS,
)
```

**3. Look up the creating request later.** The SDK records a new resource's ID on the span of the call that created it. The `anthropic.agents.create` span carries `gen_ai.agent.id`, and the `anthropic.environments.create` span carries `anthropic.environment.id`. Searching your backend for an ID such as `env_01KqmS21fqFhcjWuufz33532` leads to the originating request and its `anthropic.request.id`. SDK tracing is in beta, so these attribute names can change between versions.